An HTTP 200 does not confirm that Claude for Excel, PowerPoint, Word, or Outlook read a user's Claude account connector list. The add-in records only the most recent response it received, which may belong to an earlier page of the list or may have been unreadable, so 200 can sit beside an `mcp.fetch_status` of `error` or `timeout`. That last status code reaches your OpenTelemetry collector as `mcp.fetch_http_status` on the `agent.query` span. Expect it to be missing if no response came back, or if `mcp.fetch_status` is `no_auth` or `not_attempted`.